**A bookmarked transcript link stops working**

Developers at a weather-app startup paste links to cloud session transcripts into their bug tracker. One link now fails, and the maintainer wants to know whether the text can still be fetched.

The link is backed by the Claude Compliance API, which returns 404 `Remote session not found.` with type `not_found_error`. A remote session is one that runs in the cloud, and its ID starts with `cse_`. A session still in `pending` status gets this response, and so do three other cases: the ID does not exist, the session was deleted, or the session belongs to an organization that the calling key cannot read.

The list endpoint shows where the session stands:

```text
GET /v1/compliance/apps/sessions/remote
```

A session that no longer appears in that list has been deleted. Its transcript cannot be retrieved, so the tracker can mark the link as dead.